**Which image does a click refer to after a close-up?**

The full screenshot remains the reference for every point, even when the latest image your desktop driver returned showed only one region of the screen. If `claude-opus-5-6`, or another model that supports the computer use tool, follows that image with a `left_click`, convert its `coordinate` using the full screenshot's dimensions. The region image comes from the `zoom` tool of the beta computer toolset in Anthropic's Python and TypeScript SDKs, and it never becomes the new coordinate space.